**Starting a session when the code isn't on GitHub**

If your repository lives on another git host, a session in a Claude Code self-hosted environment has to be launched from your terminal. Change into a checkout of that repository, make sure you are signed in to claude.ai, and find the environment's ID, which starts with `ccpool_`. Success shows up as one line of JSON opening with `{"ok":true`, and you later review and merge the pushed branches on your own git host. The command is `claude -p` with the `--environment` flag:

```bash
claude -p "Fix the login bug" --environment ccpool_abc123 --output-format json
```

Self-hosted environments are in public beta for Team and Enterprise plans.